An esports organization's developer wants two safeguards on the Python service that rules on Claude requests: a captured call replayed hours later should be refused, and a repeated delivery shouldn't be counted twice.

Inference hooks, for Claude Enterprise organizations, send headers for both to the organization's AI security server. `webhook-id` uniquely identifies a delivery and equals `request_id` in the body. It works as an idempotency key and is also the first component of the signed payload. `webhook-timestamp` is the signing time in Unix seconds, written as a decimal string. The server should reject one more than 5 minutes from its own clock, whether early or late:

```python
TOLERANCE_SECONDS = 300

if abs(time.time() - int(timestamp)) > TOLERANCE_SECONDS:
    return False  # replayed, or the clocks disagree
```

A server clock that drifts that far rejects genuine requests too.